The commentary table of the variance-commentary skill, in Anthropic's anthropics/financial-services repository, reports the same columns for each flagged line. **Line** holds the account or caption. **Current / Prior / Budget** holds the three values. **Δ vs prior** and **Δ vs budget** give the change against each comparison, as both an amount and a percentage. **Driver** holds one sentence explaining the movement from underlying activity.